A bulk import at a coworking-space operator loads twenty service logins for Claude from a CSV file. Row seven fails: its label column holds a pasted fragment beginning `sk-ant-`. The developer fears a half-saved record.

None exists. When adding a credential to a Claude Tag Bundle, the Claude Tag API stores nothing if it refuses any field, so row seven can be corrected and sent again. The label maps to `display_name`, which has three rules: it is a name on one line, it can't be blank, and it can't contain `sk-ant-`.

Each add request must carry three fields: `display_name`, `allowed_hosts` (the hosts that get the credential) and `auth` (the secret and settings for the credential's type). The import can check these per row before calling `POST /credentials`. The Claude Tag API is in beta, for Claude Enterprise organizations only.